**Q: So if a customer ghosts us after we send clarifying questions, Claude for Manufacturing eventually times the RFQ out and closes it as declined, right?**

No, it stays open. The `customer-inquiry-intake` skill states that "a timeout is never a decline." After the configured interval with no reply, it tells Claude to surface the inquiry as stale, with the provisional bid/no-bid recommendation and the open questions attached. The estimator then either quotes with exclusions or drops it deliberately.

Letting the inquiry go quiet is also ruled out, because that is how the unbid book, the RFQs (requests for quote) that never get a bid, grows. The interval comes from `MFG_RFQ_STALE_DAYS`, else the profile's *RFQ stale after* line, else 5 business days, stated as the default and not plant-set.